**Configuring dispatched background sessions in Claude Code**

Dispatched background sessions in Claude Code became configurable through command-line flags in release 2.1.142. The flags are `--model` and `--effort`, `--permission-mode` and `--dangerously-skip-permissions`, and `--add-dir`, `--settings`, `--mcp-config` and `--plugin-dir`. Each of these eight is accepted by the command that starts agent view, the single list of Claude Code sessions:

```bash
claude agents
```